# Inventory: five files from a data-analysis agent, and how each appears

Suppose a Claude agent under evaluation finishes one case by writing five files. The eval uses the claude-api skill's format and is viewed in the skill's full viewer (`build-report.mjs`, which is not extracted with the skill and is often absent). The runner author writes no display code for any of them. Rendering for plots, generated HTML and SVG, screenshots, input documents and other model-written files is already built in, so the runner's job ends at saving each file under the variant directory and listing it on the turn that made it:

```json
{"role":"assistant","content":"...","attachments":[{"kind":"svg","ref":"baseline/out/case_8.svg"}]}
```

The `ref` is relative to the flow root, `.claude/hillclimb/<flow>/`.

| File | `kind` | Size | What the reviewer sees |
|---|---|---|---|
| Trend plot | `svg` | 40 KB | Drawn inline, as an `image` would be |
| Summary page | `html` | 120 KB | A sandboxed iframe that scrolls |
| Computed statistics | `json` | 6 KB | A `<pre>` block, the same as `text` |
| Write-up in Word | `file` | 300 KB | A download chip with no preview |
| Printable appendix | `pdf` | 9 MB | A download link, because of its size |

A small `pdf` would open in the browser's native viewer. The appendix misses that treatment because only paths below roughly 2 MB are embedded in `report.html`; anything bigger is left as a link. The Word document is a chip for a different reason: docx, pptx and similar formats fall outside the kinds the viewer previews. Each attachment comes with a Hide/Show toggle.